Leila is a project coordinator at a consultancy, preparing a review meeting for a client's proposed Zoom integration. A developer will draft the plan with Claude, and she needs to know which headings to expect so she can set the agenda.

The developer is working with the partner-built Zoom plugin from Anthropic's knowledge-work-plugins repository. Its plan-zoom-integration skill lists five parts for its output:

- Architecture summary
- Zoom products and APIs required
- Auth and scope checklist
- Delivery phases
- Risks, open questions, and immediate next action

Leila can give each part an agenda slot. The auth and scope checklist covers authentication and permissions, the delivery phases show the sequence of work, and the final part gathers what might go wrong, what is still undecided, and what to do next.